Turning what a person knows into reputation without self-promotion is what one Claude marketplace listing promises to experienced people, saying that their work gets to speak for itself. The same listing is aimed at builders on the asking side, those who need to think a problem through with someone who has done it before. The connector making these claims for both groups is SuperMe.